**Why `response.content[1]` can raise an IndexError**

Python code that reads Claude's tool request from `response.content[1]` assumes that text always comes first in a Claude API response. That assumption is unsafe: some responses carry no text ahead of the request, and the fixed index can then fail with an `IndexError`. The fix is to select the block by what it is, not by where it sits. The expression below returns the first block whose type is `"tool_use"`, the tool use block that holds Claude's request to call a function.

```python
tool_use = next(b for b in response.content if b.type == "tool_use")
```